Appending an ordinary tool definition to `tools` at, say, turn six edits what a Claude API conversation's earlier `thinking` blocks were signed against. On models with preserved thinking, such as Claude Fable 5.2 or Sonnet 5.5+, a mismatch with that record drops reasoning (`drop_block`) or fails the request (`error`), so a non-deferred tool must never be added this way. The same definition can be appended harmlessly when it is deferred and nothing has referenced it yet, since such an entry is excluded from the comparison. The setting that defers it is `defer_loading: true`.